Without an append-only route for summarizing history or defining a tool mid-conversation, a Claude application that uses preserved thinking falls back on two practices: measure and decide, and freeze and replay. Preserved thinking keeps a replayed `thinking` block valid only while the conversation before it is unchanged, which is why the missing route matters. This situation arises wherever on-demand compaction (`compact-2026-09-04`) or inline tools (`inline-tools-2026-09-15`), both betas, is not available.